Key-value pairs that an application attaches to its OpenTelemetry context can travel to the Claude API on every Anthropic SDK request. Whether they do is up to the application's propagator, because the SDK builds its tracing headers with it: a propagator that writes these pairs puts them in the W3C `baggage` header. An application that wants the API to get trace context, such as the `traceparent` header, but none of these pairs should register the W3C trace context propagator alone. The pairs are called baggage.